A Claude organization is not something a user needs for a basic Sign in with Claude (beta) login. A basic login here is one where the app asks only for the account identifier, the email address and the name. There is one exception: when the app is limited to the developer's organization, this allowance no longer holds for the person signing in.